Claude Managed Agents is a suite of composable APIs from Anthropic for building and deploying cloud-hosted agents at scale. It has two parts working together. One is an agent harness that Anthropic manages, the orchestration layer that decides when to call tools, how to manage context and how to recover from errors. The other is production infrastructure covering state, memory, permissions and scheduled execution. Anthropic positions it for projects ranging from single-task runners to complex multi-agent pipelines.